**Detecting lost transcript data in a session store**

Gaps in an externally stored transcript can go unnoticed, because the Claude Agent SDK continues a query after it drops a batch that the `SessionStore` adapter failed to write. The stakes are highest when the run was resumed from the store. In that case nothing remains of the dropped entries once the run ends, since the store holds the only durable copy. To find out when this happens, monitor the query's iterator for system messages whose subtype is `mirror_error`.